Every week, salespeople at an engineering firm forward a pile of confidentiality agreements to the only contracts paralegal. Many look routine, a few do not, and she has no quick way to tell which ones deserve a lawyer's close attention.

The Legal plugin for Claude has a command for sorting them:

```
/triage-nda
```

It performs rapid pre-screening of incoming NDAs (non-disclosure agreements) and categorizes each one for standard approval, counsel review or full review. With those three categories, the paralegal can see which path each agreement should follow before anyone spends an afternoon on it. Like the plugin's other functions, NDA triage is configurable to the organization's playbook and risk tolerances.

The command is a pre-screen and not a final decision. The plugin's listing says that all outputs should be reviewed by licensed attorneys, and that includes these categorizations.